An interior design app lets its floor-plan agent ask a second model for guidance. The developer wants to label those moments in the event log and wonders whether client code has to start or clean up anything for them.

In Claude Managed Agents (beta), the second model is the advisor, and the platform does both jobs. Each consultation runs as a platform-spawned thread (a separate, context-isolated event stream) named `anthropic.advisor`, which terminates itself when done. The advice is delivered to the session's primary thread as an `agent.thread_message_received` event.

The reserved name sits in a different field depending on the event. On lifecycle events such as `session.thread_created` and `session.thread_status_terminated`, it is in `agent_name`. On the delivery event, it is in `from_agent_name`. The log's labeling code should check both fields for `anthropic.advisor`. With a redacted advisor such as Claude Opus 5.6, the delivered content reads `[{"type": "redacted"}]`.